**`status` of an External Storage item**

`status` is a read-only nested attribute on each item returned by the `anthropic_beta_external_storages` data source in the Anthropic Terraform provider. It contains four nested blocks: `active`, `available`, `draining` and `pending_configuration`. The `active`, `available` and `draining` blocks carry attributes about the bucket's latest recorded check, while the schema lists no attributes under `pending_configuration`.